In the team wiki of a company that makes an interview-practice coach, a single bookmark is labeled "Opus system doc." A new hire clicks it hoping to read about safety testing and lands on a set of instructions written for a chat assistant.

The label merges two separate documents about Claude Opus 4.8 whose names both begin with "system." The system prompt page shows the prompt that Claude Opus 4.8 uses on claude.ai and the Claude apps. It is at https://platform.claude.com/docs/en/release-notes/system-prompts/overview#claude-opus-4-8. The system card covers safety evaluations and deployment decisions for Claude Opus 4.8, and it is at https://www.anthropic.com/claude-opus-4-8-system-card.

The fix is two bookmarks. A question about how Claude Opus 4.8 was evaluated for safety goes to the card on anthropic.com, which is what the new hire needed. A question about the prompt behind claude.ai goes to the page on platform.claude.com.